Governed access in Claude's Databricks integration ties Claude's reach to the permissions of the person using it. When a user signs in to a Databricks connector with their own Databricks account, Claude can access only the data that this user can access. The same holds for custom functions: Claude can execute only those that the account has permission to use in Unity Catalog. The condition matters, since the limit is stated for sign-in with one's own account.